**Organizations, groups and tags in CKAN MCP Server: a comparison**

Among the capabilities that the Claude marketplace listing claims for CKAN MCP Server is "organization and group exploration." The server, an MCP server that works with open data portals based on CKAN, devotes a matching set of three tools to each of those two things. Tags have a single tool.

| Verb in the tool name | Organizations | Groups | Tags |
|---|---|---|---|
| list | `ckan_organization_list` | `ckan_group_list` | `ckan_tag_list` |
| show | `ckan_organization_show` | `ckan_group_show` | none listed |
| search | `ckan_organization_search` | `ckan_group_search` | none listed |

The organization and group families are symmetrical. Each has a list tool, a show tool and a search tool, and swapping the word `organization` for `group` turns any name in one family into its counterpart in the other. Tags break the pattern, because `ckan_tag_list` is the only tool with `tag` in its name. Together these come to seven tools.

Exploring organizations and groups is one of four capabilities in the plugin's description. The other three, by the listing's account, are advanced dataset search written in Solr syntax, DataStore queries for analyzing tabular data, and complete metadata access. Tags are not mentioned in that description and appear only in the tool list.

The portals that the plugin is meant to explore include open.canada.ca, data.gov and dati.gov.it, which the listing offers as examples of CKAN-based open data portals. Its marketplace page is claude.com/marketplace/plugins/ckan-mcp-server.